The engineer behind a coworking space's member noticeboard is designing a database table for flagged notices. Notices get checked in groups once a day through the Claude API, and she needs to know which columns to create before writing any parsing code.

Anthropic's batch content moderation example, written in Python for `claude-haiku-4-5-20251001`, asks for a JSON object with a single top-level key, `"violations"`. Its value is an array with one entry for each message that contains a violation:

```
{
  "violations": [
    {
      "id": <message id>,
      "categories": [list of violated categories],
      "explanation": <Explanation of why there's a violation>
    }
  ]
}
```

Three columns follow from that format. `"id"` identifies the message by its position in the batch, `"categories"` lists the unsafe categories it violated, and `"explanation"` says why it counts as a violation.